Plain text from a Zoom chatbot needs only one element, `{ type: 'message', text: ... }`, placed in an array named `body`. A title is optional and is added through a `head` object with a `text` property:

```javascript
{
  head: {
    text: title
  },
  body: [
    { type: 'message', text: sanitizeMessage(message) }
  ]
}
```

The `sanitizeMessage` call cleans and shortens the text. Together `head` and the array of typed elements form the message's `content` field, as used in the chatbot example of the partner-built Zoom plugin for Claude in anthropics/knowledge-work-plugins.